Moving between workspaces in the Claude Console, say from one team's workspace to another's, starts with opening a page that is tied to a workspace, such as Files (`platform.claude.com/files`). Workspaces are the divisions that a Claude Platform organization uses to separate projects, environments, or teams. From that page, the switch is made in the sidebar with the workspace picker.